**A slow MCP tool call: background or wait**

Ravi, a data engineer, uses Claude Code in his terminal with an MCP server (a program that gives Claude extra tools) that kicks off long warehouse exports. He wants to know whether the conversation has to sit still until each export ends.

It does not when the server runs the call as an MCP task. Claude Code 2.1.319 (November 6, 2026) added support for MCP tasks in the terminal. When an MCP server runs a tool call as a task, Claude Code sends it to the background immediately and gives Claude the result once it finishes.

Some of Ravi's jobs make sense only in sequence. For those, the same release added the `CLAUDE_CODE_DISABLE_MCP_TASK_BACKGROUND` environment variable. With it set, Claude Code waits for the MCP task inside its tool call and does not move it to the background right away.